An apparent regression in a Claude API prompt caching test can be an artifact of how the test was run. Writing to the cache costs 1.25x, and if those writes make up most of what was measured, a change that saves money at no loss of quality looks more expensive than before. The fix is to run the requests one after another and begin the cost reading at request two. Measured this way, the test runs on a warm cache, which validating a caching change requires.